**Q: `create_outcome_unknown`: success or failure?**

It could be either. The Claude Tag API (beta, Claude Enterprise organizations only) returns this code with status `503` when it can't confirm that it added a credential to a Bundle:

```text
the credential may or may not have been stored; send the request again, which adds no duplicate
```

Resend the same request. It won't leave you with two copies. If the resend returns `409` with `credential_already_exists`, the credential named in `error.details.credential_id` is usually the one that your first request added, and nothing more is needed.